A pharmacologist at a biotech company is about to begin planning a trial of an injectable antibody. She asks what she should have ready about the compound.

For drugs, Step 2 of the Clinical Trial Initialization Skill asks for five things. That file opens the clinical-trial-protocol skill in Anthropic's anthropics/healthcare repository. The drug name is the official or working name of the pharmaceutical or biologic. The drug description covers mechanism of action, formulation and route of administration in 2-3 sentences. The indication is the condition or disease the drug is intended to treat. The target population describes patients by age, disease stage, prior treatments and similar traits. Special considerations include known safety concerns, prior clinical data and mechanism insights.

Because biologics are covered, her antibody fits the drug path. She can prepare a short note for each item, and the answers are saved to the metadata file that subsequent steps read.